**Q: My tool is called `get_company_financials`, so I planned to put that exact string in `allowed_tools`. Is that right for the Python Claude Agent SDK?**

Use the full prefixed name instead. Tools that come from a server registered in the `mcp_servers` option of `ClaudeAgentOptions` are named `mcp__<server name>__<tool name>`, with double underscores between the parts. If the server is registered as `"research"`, your tool is listed this way:

```python
mcp_servers={"research": research_server},
allowed_tools=["mcp__research__get_company_financials"],
```

The middle part matches the key in the `mcp_servers` dictionary. The prefixed name also shows up in tool calls. For example, the guided demo in Anthropic's agent-sdk-workshop repository prints:

```
→ calling mcp__research__get_company_financials(company='Tinplate Merchant Systems')
```